**When Claude Tag stops mid-turn on an authentication failure**

Partway through a task in a Slack thread, a request that Claude itself makes can fail an authentication check. Claude Tag then ends the turn without discarding what it had already done. Often something short-lived is responsible, such as GitHub rate-limiting the session's requests. If the failure keeps coming back, the likely reason is a needed repository that the session can't reach. The notice Claude posts in the thread for this situation begins "I hit an authentication error and couldn't finish this turn."